**When early findings shouldn't wait for the job to end**

A lint job over a large repository has found errors in its first minutes, and Claude could use them now. Claude's reply to the job's first running result was empty and was dropped, so that result is still in the last `user` message on the Claude Messages API, and the findings can't be written into it. Two steps get them through before the job ends. First, the application repeats the request. Second, once Claude has responded, it delivers the findings in a new `tool_result` for the lint call, which async tools term a late result.